**Which stop types should my Python branch cover when digging out the continuation token? I'd like to avoid attribute errors.**

Cover `max_tokens`, `server_timeout` and `pause_turn`, and guard against an empty `stop_details`. For Resumable Messages (beta) in the Python SDK, with `paused` as the result of `stream.get_final_message()`:

```python
resumption = None
if details := paused.stop_details:
    match details.type:
        case "max_tokens" | "server_timeout" | "pause_turn":
            resumption = details.resumption

if resumption and resumption.type == "available":
    token = resumption.token
```

The walrus check skips responses that have no stop details, and the `match` reads `resumption` only for those three stop types. The last condition matters because one of these stops doesn't guarantee a token: resume only when the type is `available`.